# Questions counsel ask about `/portfolio-status` flags and follow-up

These answers concern the `/portfolio-status` skill of the litigation-legal plugin in Anthropic's claude-for-legal repository, which summarizes an in-house litigation portfolio and flags anomalies.

**Why is a merely threatened matter flagged for having no legal hold?**
The hold-gap rule fires when `legal_hold.issued == false` and the status is threatened, active, discovery, trial or appeal. The skill's position is that the duty to preserve attaches at reasonable anticipation of litigation, which puts threatened matters in scope.

**What does "high-risk uncovered" mean?**
Under that anomaly rule, the matter's `risk` is high or critical and `outside_counsel.firm == null`, meaning no outside firm is recorded.

**Which blanks count as missing fields?**
Five fields are required: `risk`, `materiality`, `status`, `opened` and `conflicts.status`. A null in any one of them is flagged.

**Does the skill say what to do about the flags?**
It surfaces what needs attention and leaves priority to the user. Claude is told to close with a decision tree of next steps adapted to the rollup, using five default branches as a starting point (draft the X, escalate, get more facts, watch and wait, something else), and the lawyer picks one. A sentence or two on what to look at first appears only if something truly stands out.

**Is there a better view for many matters?**
Claude is instructed to offer a dashboard when there are more than roughly 10 matters, or any time the user asks. It would show counts by risk tier, a timeline of upcoming deadlines, and a sortable ledger with each matter's status, conflicts check and last-touched date.

**Can it serve as the official record?**
No. The skill describes itself as a working-memory rollup rather than a system of record, and it does not replace a real matter management system.